**Design note: why AI Fluency for Scientists builds what it builds**

Learners in Claude Academy's AI Fluency for Scientists (beta) make a workspace, an agent and a benchmark. Each answers a limitation that the course names.

*The workspace.* Without context about a scientist's work, AIs tend to answer generically. The course therefore shows what an AI needs to know to be helpful, namely the scientist's research, methods and goals, and how to keep that context from one session to the next. The result is a workspace where Claude already knows the research and the scientist stops explaining it.

*The agent.* A chat depends on the person directing each step, so the time savings last only while that person is there. The lessons on working agentically teach how to hand over an entire workflow and how to know whether its result deserves trust. They produce a tested skill, plus an agent that finds new papers in the learner's field and reports weekly.

*The benchmark.* New models appear often, and their public scores say little about one scientist's own work. Learners build a repeatable five-task benchmark that tells them in minutes whether a new model is better at their tasks. They also decide in advance what they will do when it is.

*The order.* Whole-workflow handoff comes after the lesson "Break a workflow down into steps." That lesson tells beginners to concentrate on small, well-defined steps and to build toward more ambitious goals as their skills grow. It also observes that checking the quality of one step is easier than checking a long, complex workflow.